**Why an idle Claude Code session's process disappears after an hour**

After an hour or more with nobody attached, a Claude Code background session that has finished or awaits your next message can have its process stopped. The supervisor, which runs background sessions, does this to free resources. Your conversation is still saved on disk, and attaching or replying resumes it. To prevent the stop, pin the session with `Ctrl+T`, a shortcut that may change while agent view is in research preview.